**Memory and app preferences in an imported export file**

Memory and app preferences take effect right away when a user imports an export file from another device into Claude Desktop on third-party (3P) and confirms that the file is their own. Claude uses the memory immediately, including when scheduled tasks run. Paused memory is the exception: it's in the export file but isn't imported. Among app preferences, the ones that apply are those that the user hasn't set on the new device.